**Q: I'm pretty new to Zoom's Video SDK on Windows. I keep searching for a transcription message class starting with "IZoomVideoSDK" and finding nothing. What are the message-type classes actually named?**

The two transcription classes in this group start with `ILiveTranscription`, which is why that search misses them. `ILiveTranscriptionMessageInfo` is a transcription message and `ILiveTranscriptionLanguage` is a transcription language. The Zoom Video SDK Windows API reference, included in the partner-built Zoom plugin of Anthropic's knowledge-work-plugins repository, puts them under session and message classes together with three others that do carry the usual prefix. `IZoomVideoSDKChatMessage` is a chat message, `IZoomVideoSDKSessionDialInNumberInfo` holds dial-in info, and `IZoomVideoSDKPhoneSupportCountryInfo` holds phone country info.